A hobbyist plans to screen-share while coding a bird-sighting journal that uses Claude to tidy up field notes. Line three of the script contains his Claude API key as a string, and he needs it out of view before the stream starts.

For local development, the Anthropic Python SDK's preferred setup has no key in the code. Called with no arguments, the client resolves credentials from the environment: `ANTHROPIC_API_KEY`, `ANTHROPIC_AUTH_TOKEN`, or a profile created by `ant auth login`.

```python
import anthropic

client = anthropic.Anthropic()
```

The constructor does have an `api_key` argument:

```python
client = anthropic.Anthropic(api_key="your-api-key")
```

That form is meant only for cases in which a specific key must be injected. A journal running on his own laptop is not such a case, so he removes the hardcoded string and uses the no-argument call.